**Code review: user profile handling in a Claude API gateway (Python)**

The gateway resells Claude API access to companies. Each company needs one user profile, the record whose `uprof_` ID attributes requests to it. The submitted code uses the Anthropic Python SDK and runs whenever a service instance starts:

```python
profile = client.user_profiles.create(
    external_user_details={"reference_id": "cust-8f2a1c", "country": "US"},
)
```

The request handler then calls:

```python
message = client.messages.create(
    model="claude-opus-5-6",
    max_tokens=1024,
    messages=messages,
    user_profile_id=id_from_client_request,
)
```

**Comment 1: wrong profile type.** Without `access_type`, the result is an `application` profile. This customer is a company purchasing API access from us, so add `access_type="passthrough"`.

**Comment 2: creation at startup.** Instances should not each make a profile. Create it once, save `profile.id` on the customer record, and have every instance fetch it from there.

**Comment 3: untrusted ID.** `id_from_client_request` comes from the caller. Customer A could supply customer B's ID and send traffic under B's profile. Resolve the ID from our record of the signed-in customer, and set it in the shared client wrapper instead of in each handler.

**Comment 4: please skip the proposed follow-up.** The pull request description suggests adding `enforcement_status` to the create call. Anthropic fills in that field and `enforcement_actions` to show restrictions or bans it has open. It also sets `programs`, the customer's status in programs such as the Cyber Verification Program, which plays no part in attribution. None of the three belongs in the request.

**Comment 5: stable IDs.** After these fixes, send the same `passthrough` ID through each conversation. A switch to or from that ID mid-conversation can drop earlier thinking blocks.